De-escalating a support issue involves the receiving team, the ticket, the customer and a record of lessons. The team that took the escalation is notified, and the resolution is entered in the ticket. The customer is told how the issue was resolved, and whatever was learned is written down so it can be consulted later. These four actions form the de-escalation checklist of the customer-escalation skill in Anthropic's customer-support plugin.